A trial attorney expects a former sales director to deny attending a meeting, although the director's earlier declaration says he was there. She wants that material ready without committing to use it.

The outline template of the `/deposition-prep` skill, part of the litigation-legal plugin in Anthropic's claude-for-legal repository, reserves a section for it:

```markdown
## IV. Impeachment material (use if needed)

[Prior statements / documents to confront with, if the witness contradicts]
```

Impeachment material here means prior inconsistent statements, drawn from documents, prior testimony or declarations, along with documents that contradict what the witness is expected to say. The heading says "use if needed" because the section is conditional: it holds what the attorney confronts the witness with if the witness contradicts it. The director's declaration would be listed in Section IV, ready for the moment he denies attending.